The time at which a Claude Managed Agents agent was archived is available straight from the archiving response. In PHP it appears as the `archivedAt` property, a date-time object that a cleanup script can format and save. That response is produced by `$client->beta->agents->archive()`, a method in the SDK's beta namespace that identifies the agent by its ID.

```php
$result = $client->beta->agents->archive($agent->id);
$archivedOn = $result->archivedAt->format(DateTimeInterface::ATOM);
```